**Alerting a single user of a Claude Desktop SSH remote session**

To tell one user that a turn is waiting for permission, has finished, or has failed with an API error, register an alert script on the SSH host for three Claude Code hook events: `Notification` with the `permission_prompt` matcher, `Stop`, and `StopFailure`.

```json
{"hooks": {
  "Notification": [{"matcher": "permission_prompt", "hooks": [{"type": "command", "command": "/path/to/alert-user.sh"}]}],
  "Stop": [{"hooks": [{"type": "command", "command": "/path/to/alert-user.sh"}]}],
  "StopFailure": [{"hooks": [{"type": "command", "command": "/path/to/alert-user.sh"}]}]
}}
```

Substitute the real script path for `/path/to/alert-user.sh`. Sending a message in a newly started remote session checks the setup, since the script fires once Claude's response ends. This `hooks` key belongs in that SSH user's `~/.claude/settings.json` on the host and must be in place before the session starts.